**The authorization server's allowlist blocks Anthropic: which procedure applies**

A source-IP allowlist that blocks Anthropic, or a location inside your network, changes how a tunneled MCP server's connector gets added in Claude Enterprise. Ask first whether the OAuth authorization server has a route on the tunnel. If it has none, set up OAuth sign-in and skip the standard connector steps. If a route exists but split metadata has not been published, the standard steps are again replaced, this time by setting the Tunnel OAuth configuration.